**Checking my understanding: the MagicSchool connector for Claude only saves material, and MagicSchool's own AI isn't writing any of it?**

That is correct. The MagicSchool Connector, which appears on the Claude marketplace as MagicSchool AI, does not use Raina, MagicSchool tools or MagicSchool AI providers to generate content. None of those three is called on to write the lesson plan or activity that you save. The connector's job is importing: it takes new content that you choose to send and saves it into your MagicSchool Resource Library, provided your organization has enabled the connector.